**Three places where thinking costs arise, and the controls for each**

On Claude Platform, the cost of thinking (Claude's reasoning ahead of an answer) can be managed with five controls. They are easiest to remember by what each one acts on.

*The reasoning being produced now.* Effort sets how readily Claude thinks. At a lower level it thinks on fewer occasions and for a shorter time, and so spends fewer tokens. The risk is reduced quality on hard tasks, which is why a developer should run several levels against the application's real prompts. The `max_tokens` parameter also acts here, but bluntly. It is the one hard limit among the five, it covers thinking and text combined, and it cuts off the answer when set too low.

*The reasoning carried over from before.* Two controls address thinking blocks left by earlier turns. Prompt caching keeps them and charges earlier turns, thinking included, at the cache read rate, a price that differs from model to model. The cache goes on matching only while the thinking settings stay the same. Thinking block clearing takes the opposite approach and deletes earlier blocks. Claude loses the deleted reasoning, and the cache misses starting at the first cleared block, so clearing works partly against caching.

*The task as a whole.* An agent loop is a series of requests, each with a separate `max_tokens`. A task budget tells Claude how many tokens the loop has so that it can pace its work. The budget is a target, and it does not act as a cap.